A developer building a grant-tracking tool ended one prompt line with "or null" and assumed empty fields were handled. In her tests, the field still gets filled when the document has nothing to put there. A line that merely ends in "or null" allows null but never tells the model when it applies. Claude Academy's Introduction to Evals course showed this in its August 2026 demo for Meridian, a fictional engineering consultancy. With such a prompt, Claude Haiku 4.5 wrote a sentence for `top_risk` in 5 of 10 reports that had no risk section, where `null` was the expected answer. In one case it promoted a routine permit note to top risk. Results will differ on newer models. Her fix is to state in the prompt exactly when `null` is the right answer.